**Decision guide: which kind of memory does a Claude API agent need?**

*Is the problem inside one session or between sessions?* When a single conversation grows too large, compaction (summarizing the conversation) and tool-result clearing (dropping old, re-fetchable tool outputs) are the relevant features. Each works only on the current context. When tomorrow's session must know what today's session found, they offer nothing, because the new window starts empty. That need calls for memory.

*Would a hand-built store do?* The simplest version is a key-value store, written after one session and read into the opening prompt of the next. In Python:

```python
class SimpleMemoryStore:
    def __init__(self):
        self._store: dict[str, str] = {}

    def save(self, key: str, value: str) -> None:
        self._store[key] = value

    def load(self, key: str) -> str | None:
        return self._store.get(key)

    def keys(self) -> list[str]:
        return list(self._store)

store = SimpleMemoryStore()
store.save("lifespans", "C. elegans: ~18 days. Mouse: ~24-30 months.")
preamble = "\n".join(f"- {k}: {store.load(k)}" for k in store.keys())
```

This illustrates the pattern, yet every choice about what to save and when to load it falls to the developer. The model is better placed for that job, since it knows in the middle of its reasoning which facts matter and when it needs them back.

*What is the native option?* The Claude API's `memory_20250818` tool moves those choices into the model's tool-use loop. It also replaces keys and values with full file operations.

*Does the native tool remove all the work?* It does not. The API contributes the tool protocol and a system prompt that it injects automatically, but it supplies no storage. A team that picks `memory_20250818` must still write the file backend that holds the data.